**Two server-side fixes for SSH encryption problems in Claude Desktop**

Some encryption problems that Claude Desktop reports, for example as `Incompatible SSH server`, are repaired on the server. One fix is a request to the server's administrator to update its SSH server, which applies when the details read `no matching` and then `host key`, `cipher` or `MAC`. The other is to give the server an additional key exchange method, which applies when the details read `SSH key exchange` or `no matching key exchange`. Either fix is followed by quitting and reopening Desktop.